**Q: We turned on the built-in browser in Claude Desktop for our third-party deployment. Can Claude open any site out of the box, or do we have to approve sites first?**

By default Claude may open sites. The managed-configuration key that decides this in Claude Desktop on 3P (third-party deployments) is `builtinBrowserDefaultDomainPolicy`, an enum available since version 2.2553.0. It accepts `allow` or `block`, and leaving it unset means `allow`.

To approve sites first, set it to `block`:

```json
{
  "builtinBrowserDefaultDomainPolicy": "block"
}
```

The policy restricts only Claude. Your users can still view any site in the built-in browser under either value. Under `block`, the sites on your allowed list (`builtinBrowserAllowedDomains`) open even if the separate `allowedEgressHosts` key leaves them out.